An agent built on the Claude API that runs out of steps before finishing an eval task appears, to an outside observer, to lack the capability. The same impression arises when a tool is missing, when the retry policy quits early or when a template loses context. Changing only the surrounding setup while the model stays constant, or the reverse, shows which layer is responsible, where such a comparison is practical. Constraints that come from the setup rather than the model are called scaffold limitations.